`rescheduling` and `terminated` are the two Claude Managed Agents session statuses that can follow an error, and the kind of error decides which. After a retryable error the session shows `rescheduling`, meaning it is ready to be picked up by the orchestration system. After an unrecoverable error it shows `terminated`, an irreversible state in which the session is unusable. A session that completes also ends as `terminated`, so that status needs a fetch of the session before it is read as a failure.